**Q: I granted every `aws-external-anthropic` action for Enterprise Frontier Safeguards setup on Claude Platform on AWS. My policy is complete now, yes?**

Not if it lacks the AWS STS permissions. The IAM principal that sets up Enterprise Frontier Safeguards (EFS, in beta) also needs these two actions:

- `sts:GetWebIdentityToken`
- `sts:TagGetWebIdentityToken`

Both are part of the `AnthropicFullAccess` policy, so a principal with that policy already has them. When you write a policy of your own, you have to grant the pair yourself, in addition to the `aws-external-anthropic` actions. Granting only one of the two doesn't meet the requirement.